A deployment role named to match the project can end up locked out of the very bucket it builds. The bucket policy for customer-owned storage in the Enterprise Frontier Safeguards beta rejects IAM roles by name prefix, sparing only the roles that belong to the setup. Check each role of your own, the one running the setup file included, and make sure that neither its name nor its path contains `anthropic-efs-`.